Claude Fable 5.1 accepts two kinds of input, text and images, and produces one kind of output, text. Its specifications also give two cutoffs. The reliable knowledge cutoff marks the date through which the model's knowledge is most extensive and reliable, and for Claude Fable 5.1 it is June 2026. The training data cutoff is listed separately and lands in the same month, June 2026.